Before a spring fundraising drive, Tomás, who handles communications for an animal shelter, wants to see what a new ad campaign would look like. He is nervous that merely asking for one will launch it.

With the Toffu plugin for Claude, drafting a change is a separate step from making it. Toffu, which links Claude to ad accounts such as Google Ads and Meta Ads, has a family of tools whose names begin with propose_. Examples in its marketplace listing are propose_change, propose_create_campaign, propose_update_ad_set and propose_write. Each of them stores the change and returns a preview, and the listing says of this step, "Nothing reaches the ad account." For Tomás, a call to propose_create_campaign yields a stored proposal and a preview to read. The proposal runs only if it is later applied with apply_change or apply_write.